A team lead at a weather-app shop is preparing for a new hire. She wants to generate a credential for his coding assistant ahead of time, but the Claude Console won't let her. She also wonders what happens to the credential of a contractor who leaves on Friday.

Both questions concern the Claude Code workspace, which Anthropic creates automatically when a member first signs in to Claude Code with a Claude Console account. Claude Code mints a per-user API key in this workspace at sign-in, and keys cannot be created in it manually from the Console. The new hire gets his key by signing in.

For the contractor, removal is enough to disable that key. A Claude Code key stops working if its owner is removed from the workspace or the organization. Workspace keys differ in this respect, so she should not assume the same behavior for them.